**I'd like a dry run of the Enterprise Frontier Safeguards platform application for Amazon Bedrock: link our AWS account to a throwaway Anthropic organization, look around, then unlink. Fine?**

Skip the dry run. After the Verification Portal links an AWS account to an Anthropic organization, you can't unlink it yourself.

Use the real organization from the start, in these steps:

1. Sign in to the Anthropic organization that will hold your user profiles, the records that identify your end customers to Anthropic.
2. Link your AWS account and apply to be an Enterprise Frontier Safeguards (EFS) platform.
3. Accept the EFS terms for customer use.

Confirm which organization you are signed in to before step 2, since that is the step that creates the link.